A logistics team calls Claude through Amazon Bedrock to sort incoming freight emails. One developer, asked how long those emails are kept, has been reading Anthropic's retention rules and copying them into the team wiki.

Those are the wrong rules for this setup. On Amazon Bedrock the cloud provider is the data processor, and the same holds for Claude Models on Google Cloud (Google managed). Anthropic's zero data retention (ZDR) arrangement, which stops prompts and responses from being stored at rest apart from legal and misuse exceptions, has its counterpart in the provider's own controls. So does Anthropic's HIPAA readiness arrangement.

The developer should take the wiki's answer from Amazon Bedrock's data retention and compliance policies, which describe the equivalent controls. A team on the Google managed offering would consult that platform's policies in the same way.